"Can it go on the spare Windows server?" asks Marek, the IT generalist at an accounting software firm. He is choosing a host for a service that will let developers use Claude Code with the company login, and he would like to try it on his MacBook first.

The service is the Claude apps gateway, which ships inside the `claude` binary and starts with `claude gateway --config gateway.yaml`. The Windows machine is out: Windows isn't supported as a server platform, and the gateway server runs only on the native Linux binary. His MacBook is usable for the trial, since macOS works for local development.

Versions matter at both ends. The machine running the gateway server and every developer's machine need Claude Code v2.1.195 or later. To get the latest release, run:

```bash
claude update
```